**Compliance API transcripts for Microsoft 365 sessions: that's listed as an Enterprise feature, correct?**

Correct. In Anthropic's Claude changelog, the entry announcing general availability of Compliance API transcripts of Microsoft 365 sessions is tagged with the Enterprise account type. It carries two department tags as well, Security and Legal, and its product is given as Claude. The announcement itself concerns the Compliance API's local session endpoints, which became generally available for Claude for Microsoft 365 sessions in Excel, PowerPoint, Word, and Outlook. Enterprise is the only account type that the entry lists.